**Brightdeck: a presentation plugin for Claude**

Brightdeck, also called A.I. Slides by Brightdeck, is a plugin listed in the Claude marketplace. Its tagline there reads "Create presentations and slides, compatible with PowerPoint", and its purpose is to let a person build PowerPoint presentations directly inside Claude.

The basic interaction, as Brightdeck's listing describes it, starts with a description. The user says what deck is needed, and Brightdeck generates a designed presentation that includes tables, charts and illustrations. The result exports to native PowerPoint, the .pptx file format, and the listing states that it is fully compatible with three presentation programs: PowerPoint, Google Slides and Keynote.

Input can take two broad forms. In the first, the user supplies a short starting point, which may be a topic, an outline or a prompt, and Brightdeck produces a full presentation from it. In the second, the user already has written material. Documents, reports and rough notes can all be turned into a slide deck, so the content doesn't need to be arranged as slides beforehand.

Two further features apply once slides exist. Brightdeck provides speaker notes on every slide. It also lets the user refine slide content in a chat-based conversation, which means that revisions are requested by talking through the changes. A user who began from rough notes, for example, can read the generated slides and then continue the conversation to adjust what they say.